If you're already signed into a site in your browser, Claude Code can reach that site during a browser task, because Claude shares the browser's login state. For these tasks Claude opens new tabs. Both behaviors belong to the integration between Claude Code and the Claude in Chrome extension, which provides browser automation from the CLI or the VS Code extension.